**Non-root worker can't set up memory**

*I switched our Claude Managed Agents self-hosted worker to an unprivileged user. Sessions with memory stores now fail, and the log shows `cannot create the memory store's folder` followed by `the worker host must make this mount path writable`. Which path?*

It's `/mnt/memory`. The SDK worker downloads each attached memory store into a directory beneath that path, and those two lines together mean the user running the worker isn't permitted to create directories there. Create the path and give the worker's user ownership of it:

```bash
mkdir -p /mnt/memory && chown <worker-user> /mnt/memory
```

Replace `<worker-user>` with the account that your worker process runs as. If the worker runs in a container, the image needs a writable `/mnt/memory`.